The "Save changes" button completes group mappings setup for just-in-time (JIT) or SCIM provisioning in a Claude or Claude Console organization. Before clicking it, the administrator verifies that all necessary groups from the Identity Provider (IdP) are mapped to the appropriate roles and seat types. Every user who needs access must already belong to the appropriate groups at the moment the configuration is saved. Those users should also be assigned to the Anthropic application in the IdP, an assignment made earlier when single sign-on (SSO) was enabled. JIT is available for Team, Enterprise and Console organizations, and SCIM for Enterprise and Console organizations only.